**Q: Register server is greyed out in Claude Tag's Connect an authorization server dialog. What am I missing?**

The button stays disabled until you select the checkbox **This authorization server checks that each token's subject belongs to your organization**. It confirms that your server makes the subject check, at minimum rejecting identity tokens whose `sub` doesn't start with your **Subject prefix** (or pinning `iss` and checking `tenant`). A server that doesn't make this check must not be connected.

After you click **Register server**, the token's audience (your **Issuer URL**, or the token endpoint if that field was empty) is registered as a gateway. Its connection check, the console's automatic probe, is marked **Skipped** because it doesn't run for token endpoints.